# Worked example: answering a risk question with RAG and Claude

This example follows one question through Retrieval Augmented Generation (RAG), a technique in which an application sends Claude selected pieces of a document instead of all of it. The document here is a long financial report.

**Step 1: Preprocess.** Before any question arrives, the report is cut into smaller pieces, known as chunks. They might correspond to parts such as "Auditor's Report", "Key Performance Indicators", "Market Data", "Risk Factors" and "Strategy Outlook".

**Step 2: Receive the question.** A user types, "What risks does this company face?"

**Step 3: Search.** The application looks through its chunks for material relevant to that question and finds the one about "Risk Factors".

**Step 4: Build the prompt.** The question goes inside `user_question` tags, and the retrieved text goes inside `financial_document` tags. The other chunks stay out.

```
Answer the user's question about the financial document.

<user_question>
What risks does this company face?
</user_question>

<financial_document>
[text of the "Risk Factors" chunk]
</financial_document>
```

**Step 5: Check what was left behind.** The selected chunks may not hold all the context Claude needs. In this report, "Strategy Outlook" describes how the company intends to handle the risks it lists. A prompt containing only "Risk Factors" gives Claude the risks without those plans, so important context is missing.

Steps 2 through 4 repeat for every new question, and each time only the chunks relevant to that question are included.